**Questions about labels on the short Operations page**

The answers below concern the short Operations page rendered by the morning-plant-pulse skill in the Claude for Manufacturing plugin.

*Why does the freshness line say "Not a complete plant day: …"?*
The day holds fewer shifts than most days, and the line gives the shifts that are in. A missing plant profile produces a different ending: "Times are plant local, assumed <zone>; no plant profile." Unless sources disagree, freshness is one line and not a table.

*What does "Safety status: not assessed" mean?*
The asset in the machine decision has had no diagnosis since its last failure. That decision is capped at four sentences: this label when it applies, the actions, one evidence line, and "Precaution, not a finding: …", which accompanies lockout advice only.

*When does the machine decision mention lockout?*
It does so when the asset is on the lockout list or under repair. It also does so when the records show a repeat failure or a seizure and the asset has not been diagnosed since.

*Why is the Month view marked "Partial month"?*
Month covers the 1st through the selected day and keeps that mark until the last day. Week means Monday to Sunday around the selected day. The Day / Week / Month control changes only Output, Downtime, and Scrap, cost and quality, and clicking a day in any breakdown opens it.

*Does "Mismatched records · N" include every class?*
No, only classes 1–5 and 8. It sits in the collapsed Data problems block, together with waiting on a decision, other gaps, run assumptions, part-number normalizations, integrity flags, and checked, nothing wrong.